**`ClaudeSDKClient` (Claude Agent SDK, Python)**

`ClaudeSDKClient` is a context manager in the Claude Agent SDK, and it is the equivalent of `Runner.run(agent, msg)` in the OpenAI Agents SDK, the call that runs an agent on a message. An app being ported replaces its `Runner.run` calls with this client. The Claude Agent SDK also offers a stateless function named `query()`.